**From one sentence to a full MCP App project**

Server code, UI, and configuration files for an interactive Model Context Protocol application (an MCP App) can all come from a short request to an AI coding agent. "Create an MCP App that displays a color picker" is enough, and the sentence does not need to name any skill. The agent identifies the relevant skill itself and loads the instructions before scaffolding. This depends on having already installed that skill, `create-mcp-app`.